Adding a custom tool to an agent in the Claude Cookbook's async multi-agent orchestration recipe means supplying an async handler in the `extra_dispatch` dict, keyed by tool name. Without one, the call returns an error string as its result:

```python
elif block.name in extra_dispatch:
    out = await extra_dispatch[block.name](block)
else:
    out = f"error: no dispatch for {block.name}"
```

The two messaging tools, `send_message` and `wait_for_message`, need no entry because they are handled against the shared hub. This routing sits in a standard tool-use loop that calls `client.messages.create` in the Anthropic Python SDK with `max_tokens=2048`. Every agent uses that loop, `run_agent(hub, name, system, first_user_turn, tools=None, extra_dispatch=None, max_turns=20)`.